A health coach wants to try tough questions on a new AI assistant before members use it, but she can't write code and doesn't want to wait on a developer. Wondr Health's clinical and coaching teams got a tool for this while Wonda, the company's Claude-powered AI coach, was being built. A Next.js testing console on Vercel gave them direct access to test Wonda's responses without engineering support. They could test across six user personas, each built with realistic simulated metadata. Wondr's team put 700+ questions through Wonda before any real participant met the AI coach, covering onboarding workflows, human escalations and specific questions about Wondr content. Anthropic's case study credits the console with earning the clinical team's trust.